An architecture firm's drawing-review agent runs for hours in a sandbox and calls Claude with the firm's own OAuth access token, issued through Linked billing in the Claude Platform OAuth beta. The product's back end refreshes that token regularly, and the developer has to get each replacement inside.

The delivery path has two parts, both owned by the developer. First comes a channel, which the developer builds, that carries every new token from the back end to code in the sandbox. Second is that receiving code: it runs as the agent's user and writes the token into a `credentials` directory with mode `0700`. In Python the directory is prepared like this, where `config_dir` is a `Path` to the configuration directory:

```python
credentials_dir = config_dir / "credentials"
credentials_dir.mkdir(mode=0o700, parents=True, exist_ok=True)
```